Sending an untyped map as the schema doesn't force a Go program to handle an untyped result. With Claude's structured outputs (replies that obey a JSON schema), the Claude Go SDK returns the JSON in a text block, and a struct like `ContactInfo` with tags such as `json:"demo_requested"` can receive it. Loop over `message.Content`, switch on `block.AsAny().(type)`, and where the variant is `anthropic.TextBlock`, call `json.Unmarshal`.

```go
for _, block := range message.Content {
	switch variant := block.AsAny().(type) {
	case anthropic.TextBlock:
		var contact ContactInfo
		json.Unmarshal([]byte(variant.Text), &contact)
		fmt.Printf("%#v\n", contact)
	}
}
```